Clicking "approve" on every directory listing has worn out the maintainer of a photo-archive organizer. Its agent renames and sorts thousands of image files, but he is also uneasy about letting any shell command run unchecked.

Claude Managed Agents has a middle setting: the `auto` permission policy, placed in the `default_config` of the prebuilt toolset.

```yaml
type: agent_toolset_20260401
default_config:
  permission_policy: {type: auto}
configs: [{name: web_fetch, enabled: false}, {name: web_search, enabled: false}]
```

Under `auto`, the server assesses each tool call and takes one of three paths. A call judged safe runs. A high-risk call is denied. A call that the server cannot judge is paused. The archive work moves ahead on the calls judged safe, though he should still expect some pauses. For a tool that a person must always review first, `always_ask` is the policy to put on that tool.